**Q: Building a timeline of when Anthropic staff viewed our content. I sort feed items by creation time out of habit. Good enough?**

For that timeline, sort by `accessed_at`. An Access Transparency event (`anthropic_access` on the Compliance API Activity Feed) has two RFC 3339 timestamps with different meanings. `accessed_at` is when the access occurred, whereas `created_at` is when Anthropic recorded the event:

```json
"created_at": "2026-06-08T17:12:09.812446Z",
"accessed_at": "2026-06-08T17:12:06.478035Z"
```

In this example, the recording came about three seconds after the access. Neither value tells you when the event became readable. The `accessed_at` time might be earlier than the moment the activity is visible in your feed, and although an event usually appears shortly after `created_at`, it can lag. Let your timeline accept late arrivals.